**Same base URL in both places, but the console connection is unused**

Suppose the base URL on the Enterprise Admin Console's **Connection** page is identical to the address in a computer's managed settings, and Claude Code in the terminal still ignores the organization's connection. Leftover variables in the managed settings can cause this. With a duplicated address, the managed settings must not contain `ANTHROPIC_CUSTOM_HEADERS` or `CLAUDE_CODE_SKIP_BEDROCK_AUTH`. An organization on another provider should delete that provider's version of the same variable. These entries are deleted from the computer's managed settings.